The worker-classification skill in Anthropic's employment-legal plugin (claude-for-legal repository) contains a prospective-only hard gate that runs before Step 1 intake, the information-gathering step. Claude is told to ask whether the work has already started. If the engagement exists in any form, for any duration, Claude must stop, output the block headed "Out of scope — existing arrangement." and wait for a response. If the work has not yet begun, Claude proceeds to load context.